**Is Claude Opus 4.8 only reachable through Anthropic's own API? We'd rather go through a cloud provider.**

No, the Claude API is one of seven platforms that offer Claude Opus 4.8. The other six are:

- Amazon Bedrock
- Amazon Bedrock (bedrock-runtime)
- Claude Platform on AWS
- Claude Models on Google Cloud (Google managed)
- Claude Models on Google Cloud (Anthropic managed)
- Microsoft Foundry

That gives you three AWS options, two on Google Cloud and one from Microsoft. Before committing, keep in mind that Claude Opus 4.8 has the status "Active (legacy)". It remains available, but developers should consider migrating to Claude Opus 5.6, the current Opus model.